"How much could the first round cost us?" asks the manager funding tests for a bug-report deduplicator built on the Claude API. The plan opens with the top model tier, which makes her nervous.

The staircase walk searches a grid of Claude model tiers and effort levels, entering at the highest cost-plausible new-generation tier at low effort. That first probe is budget-bounded, because it is the top tier's cheapest cell.

The exposure comes if it fails. The walk then steps right along the top row to higher effort. Normally an incumbent, the passing cell recorded so far, limits which cells may be tried to those projected under its cost. Before the first pass no incumbent exists, so this rightward walk is cost-unbounded by construction. That is the price of the regime probe, which shows whether any top-row cell clears the quality floor.